Auto mode, the Claude Code permission mode in which a classifier model reviews actions, falls back to Manual mode at session start when it isn't available. The fallback applies whether `auto` was selected by the `--permission-mode` flag, a settings file, or the built-in default. Auto mode is unavailable if the session doesn't meet the availability requirements, for example because a settings file turns it off or the model doesn't support it. It is also unavailable when Anthropic has temporarily turned it off server-side.